**Q: I'd love to know what the sessions idling on our Claude Code self-hosted runners have cost. Can Prometheus tell me?**

It can, if you join the runner's idle metric, `claude_code_self_hosted_runner_session_idle_seconds`, to Claude Code's cost metric on the `ccr_session_id` label. The runner's metric doesn't carry that label, so `label_replace` builds it from the runner's `session_id`:

```text
sum by (ccr_session_id) (claude_code_cost_usage_total)
and on (ccr_session_id)
label_replace(
  claude_code_self_hosted_runner_session_idle_seconds > 600,
  "ccr_session_id", "cse_$1", "session_id", "session_(.*)"
)
```

A `session_id` of the form `session_…` becomes a `ccr_session_id` of the form `cse_…`, and `> 600` keeps sessions idle for more than ten minutes. The runner is the process that executes cloud sessions on your hosts in a self-hosted environment, a public beta on Team and Enterprise plans.